**Can Claude look up our Sentry errors while we're working an incident?**

*Our on-call folks keep pasting stack traces into threads by hand. We use Claude Tag. Is there a way for it to just fetch them?*

Yes. Claude Tag has a Sentry connector, and once an admin connects it, Claude can pull errors and stack traces from Sentry into your incident threads. The condition is the channel: this works in any channel where the Sentry connector is turned on, so Claude won't have that access in a channel where it is off. A connector, in Claude Tag terms, is a service an admin adds under Organization settings > Claude Tag > Claude's connectors.